**Meeting poll endpoints in the Zoom Meetings API**

The Polls tag in the Zoom plugin's Meetings inventory (anthropics/knowledge-work-plugins) includes six operations under `/meetings/{meetingId}`. The `/polls` path lists and creates polls, `/batch_polls` performs batch poll creation, and `/polls/{pollId}` fetches, updates or deletes one poll. The update uses `PUT`.

```
GET    /meetings/{meetingId}/polls            meetingPolls
POST   /meetings/{meetingId}/polls            meetingPollCreate
POST   /meetings/{meetingId}/batch_polls      createBatchPolls
GET    /meetings/{meetingId}/polls/{pollId}   meetingPollGet
PUT    /meetings/{meetingId}/polls/{pollId}   meetingPollUpdate
DELETE /meetings/{meetingId}/polls/{pollId}   meetingPollDelete
```

Operation IDs are shown in the right-hand column.